`pushMessages()` is the basis of the manual pattern that PHP developers use to inspect or replace tool error content with the Claude API's PHP SDK tool runner, a beta helper that executes tools for Claude. The pattern is needed because the runner does not currently expose tool results before appending them. Left to itself, it catches any exception thrown from a tool's `run` closure and automatically sends Claude a tool result with `is_error: true`.